`api_key_ids[]` and `actor_ids[]` are separate Usage and Cost Analytics API (beta) filters that can both take an API key ID yet answer different questions. `api_key_ids[]=apikey_...` matches each request that the key authenticated, no matter which identity the request is attributed to. `actor_ids[]=apikey_...` is narrower and matches only the requests whose actor, the attributed identity, is the key itself.